**Q: Do any of the Windows-only Zoom Meeting SDK controllers lead further down, or do they all stop at one level?**

A: Two of them lead further. In the singleton tree of the Zoom Windows Meeting SDK, as mapped by the navigation guide in the partner-built Zoom plugin (Anthropic's knowledge-work-plugins repository), the Windows-only controllers sit at Level 2 under `IMeetingService`, and most are leaves with no children. `IAnnotationController`, which handles drawing and annotation on shared content, leads to the Level 3 `ICustomizedAnnotationController`, marked for Custom UI. `ICustomImmersiveController` leads to the Level 3 `ICustomImmersivePreLayoutHelper`. Both of those Level 3 children are leaves, so neither branch goes any deeper.